**When to enable `caching` for the advisor tool**

The `caching` option of the advisor tool (`advisor_20260301`, beta on the Claude Messages API) should be enabled selectively as a matter of cost control. The advisor tool lets an executor model consult a higher-intelligence advisor model for guidance. Turn `caching` on only for conversations in which you expect three or more advisor calls, and leave it off when you expect fewer.